Cells with `pct_counts_mt` of 20 or more and genes seen in fewer than 3 cells are removed before totalVI training in Anthropic's Bio-Research plugin. Mitochondrial genes are recognized by human (MT-) and mouse (mt-, Mt-) prefixes. Earlier, cells missing from either CITE-seq modality are dropped with `adata_rna.obs_names.intersection(adata_protein.obs_names)`, and the protein values and names go into `obsm["protein_expression"]` and `uns["protein_names"]`. These are the opening steps of `analyze_citeseq` in the scvi-tools skill's totalVI reference.

```python
adata.var['mt'] = (
    adata.var_names.str.startswith('MT-') |
    adata.var_names.str.startswith('mt-') |
    adata.var_names.str.startswith('Mt-')
)
sc.pp.calculate_qc_metrics(adata, qc_vars=['mt'], inplace=True)
adata = adata[adata.obs['pct_counts_mt'] < 20].copy()
sc.pp.filter_genes(adata, min_cells=3)
```